**Q: Claude Messages API streaming: what transport, and what comes through?**

The transport is server-sent events. With streaming, a Messages API response reaches you incrementally, so the model starts sending output before the full response is complete. The increments are called deltas, and they include text, tool use, and extended thinking.

In practice, you can process output as it arrives, updating your user interface or performing other tasks in parallel. Users see the model's output in real time, which can significantly improve how responsive your application feels. The metric that becomes particularly relevant is time to first token (TTFT), the time from sending the prompt until the model generates the first token of its response.